An online bike shop is moving its support bot from the Claude API to Amazon Bedrock and wants open conversations to continue with Claude's earlier reasoning intact. The team also plans to rewrite the system prompt during the move.

The reasoning travels in each thinking block's `signature`, an encrypted copy of the full thinking, and signatures work across platforms. Two limits matter for the plan. First, blocks from some models work only in the account that produced them or in a linked account, so the team should check the rule for its model. Second, on models with preserved thinking, a block is also tied to what comes before it: the system prompt, the tools, and the earlier messages.

On such a model, the shop should keep that earlier content the same for open conversations and introduce the rewritten prompt in new ones.